Running one of Anthropic's Compliance API cURL examples unchanged requires a Compliance Access Key in the variable those examples read:

```bash
export ANTHROPIC_COMPLIANCE_ACCESS_KEY=sk-ant-api01-...
```

To call the Activity Feed with a Console Admin API key instead, edit the command so it reads that key from a variable of its own. The separate name means exporting the Admin key leaves any Compliance Access Key intact. Set it like this, then write `$ANTHROPIC_ADMIN_KEY` in the command:

```bash
export ANTHROPIC_ADMIN_KEY=sk-ant-admin01-...
```